**Q: I'm new to the commerce-builder plugin. I gather everything the eval command produces goes into an `evals/` folder in my project. Have I got that right?**

You have. Under `/author-commerce-evals`, the command in the commerce-builder Claude Code plugin (anthropics/commerce-agents) that builds an eval suite for a shopping or merchant agent, three kinds of material live in the project's `evals/` directory. These are the eval cases, the recordings (stored outcomes of live runs), and the baseline, a file of known failures that CI replays the recordings against. The directory itself is created by the commerce-builder scaffold, the `/scaffold-commerce-agent` command that sets up an agent on the reference packages.